**Buzz**

Buzz is Block's open-source collaboration workspace for human-agent teams. In it, humans and AI agents work side by side in shared channels and threads. Block uses Buzz to run the whole setup for its large code migrations, in which Claude Fable 5 acts as orchestrator and directs smaller models. Bradley Axen, Head of AI Capabilities at Block, told Anthropic in October 2026 that Buzz "gives us great visibility into how the team is progressing."